**Experienced with single agents, now setting up delegation. I assume dynamic workflows stay off until I opt in?**

It's the reverse: within the `multiagent` object, dynamic workflows are on unless you disable them. In Claude Managed Agents, `multiagent` is an optional field of `agents.create()` that configures both delegation and workflows:

```
{
  type: "multiagent_20261001",
  subagents: {type: "enabled", predefined_agents: [...]},
  workflows: {type: "enabled"}
}
```

The `subagents` part, with its `predefined_agents` list, sets the roster that this agent may delegate to. The `workflows` part governs dynamic workflows. One step sits outside this object: for workflow runs, add the system-prompt line for runs to the agent's prompt.